Two hours instead of two weeks is the comparison Anthropic's customer case study draws for one AI app-building platform. The two-week figure is how long a freelancer would traditionally need for a project, and the two-hour figure is how long the same kind of project takes on the platform. That platform is Emergent, which runs on autonomous coding agents built with Claude.